Before installing anything, a freelance podcast researcher likes to know what is inside it and where the output comes from. He needs written versions of interview videos on YouTube, and he wonders whether a plugin for Claude would send them to some outside transcription service or ask him for a key.

The YouTube Transcriber plugin for Claude includes one skill, named `youtube-transcriber`. That skill transcribes YouTube videos and playlists by extracting auto-generated captions directly from the browser. The origin of the text is therefore the captions generated automatically for the video. On his two worries, the skill's description says "no API key, no external service, completely free." Those are the description's own claims.

He can read this under "What's included" on the plugin's Claude marketplace listing, claude.com/marketplace/plugins/youtube-transcriber, where `youtube-transcriber` is the only item shown and is labeled as a skill.